The effort level, set to `low`, `medium`, or `high`, affected two Fable versions differently on the 44 fully graded tasks of DeepResearch Bench II, a research benchmark Anthropic ran on November 3, 2026. Moving from `low` to `medium` added 1.9 points for Claude Fable 5.1 (95% interval 0.6 to 3.1) and only 0.6 for pre-release Claude Fable 5.2 (-0.6 to 1.8). Moving from `low` all the way to `high` added 2.3 points for Fable 5.1 (1.3 to 3.3) and 3.3 points for Fable 5.2 (1.7 to 4.9).